**Requests for patent claims or an opinion of counsel**

A patent attorney or prosecutor is the right destination for anyone who asks Anthropic's IP counsel plugin to draft patent claims or to give an opinion of counsel. Both tasks were excluded by design, so Claude is instructed to refer the request onward and not attempt it. The exclusion and the referral rule are stated in the cold-start-interview skill of the ip-legal plugin, found in the claude-for-legal repository.